**We're porting a Claude toolset driver from Python to TypeScript. Do the constructor settings behave differently over there?**

The options of the beta browser and computer toolset classes mean the same thing in both SDKs, and only some spellings change. For the three options that both classes accept:

- `configs` keeps its name and decides which members (the toolset's individual tools) are enabled.
- `confirm` keeps its name and is the callable that approves or refuses each call.
- `tool_configs` becomes `toolConfigs`. It sets fields for the toolset's `tools` entry, such as `cache_control`.

One restriction carries over too. Options are fixed once the instance is constructed, so none of them can be changed afterwards in either language.